Jira, GitHub and internal databases are examples of existing systems that a team can connect to Claude Code, Anthropic's agentic coding tool. The connection is made via MCP. This is stated on the page for "Claude Code: Foundations", Anthropic's one-hour introductory webinar, among the things attendees will learn.